A hotel group's regional developer is building a small internal dashboard for one of the group's Claude Enterprise organizations. She asks that organization's owner for a key that can list members, and he reports that he can't grant it.

The limit comes from how Enterprise Admin API key scopes are selected. A scope is a permission that a key holds, such as `read:members`. An organization owner may choose Compliance API scopes alone, and only for a key belonging to their own organization. The primary owner has no such restriction and may choose any scope.

Because `read:members` is part of Admin API user management and not the Compliance API, the request has to go to the primary owner. The same applies to scopes for spend limits, analytics or plugins.